**What is Ando? I saw it on the Claude marketplace and couldn't tell what it's for.**

Ando is a plugin listed on the Claude marketplace, and its subject is team messaging that involves both people and AI agents. The listing names three things you can do with it. You can read shared conversations, you can find decisions together with source links, and you can send team updates with context. In practice, someone trying to locate a decision a team made would look for it through Ando and get a source link with the result. Its tagline reads: "Team messaging for people and AI agents: read shared conversations, find decisions with source links, and send team updates with context."